**The 150,000-token compaction threshold**

150,000 tokens is the threshold of the default input-token trigger for compaction in the Claude beta Messages API, and it applies unless a different value is configured. While an input-token trigger is in effect, the threshold acts as a lower bound on the size of a context that compaction summarizes and closes. The output and tool results of the final iteration can carry the context past that number. In `usage.iterations`, every context closed this way corresponds to a `compaction` entry.